**Q: We require the sandbox in our Claude Code managed settings, but our iOS team still wants Claude to run and test their app in the simulator from Claude Desktop. Do we have to choose one or the other?**

You can have both. Set the managed setting `allowMobileSimulatorToolsOutsideSandbox` to the JSON boolean `true`, which keeps Claude's iOS Simulator tools on where managed settings require the sandbox. These are the tools Claude uses with the iOS Simulator pane in the Code tab.

```json
{
  "allowMobileSimulatorToolsOutsideSandbox": true
}
```

Two conditions apply. Set the key wherever you require the sandbox, and make sure users run Claude Desktop v5.1231.0 or later.